`read:org_audit` alone, or `read:compliance_org_data` paired with `read:compliance_user_data`, is what a key needs before the Compliance API's Security posture endpoint fills `attested_by`, the object naming who attested to a control. Even then it is `null` if that person's account is deleted or being deleted, or if the endpoint does not return who attested for the organization. The object identifies the person only by `user_id`, the same value as the `actor`'s `user_id` on the attestation activity. List organization users gives names and email addresses, though only for current members.